# Practice set: valid or rejected? Five pairings for the Claude advisor tool

Each item names an executor (the model that performs the task) and an advisor (the model it consults through the beta `advisor_20260301` tool). Decide whether the Claude API accepts the pair.

1. Executor Claude Haiku 5.5, advisor Claude Haiku 5.5
2. Executor Claude Sonnet 5, advisor Claude Sonnet 4.6
3. Executor Claude Sonnet 5.6, advisor Claude Opus 4.7
4. Executor Claude Mythos 5.2, advisor Claude Fable 5.1
5. Executor Claude Sonnet 4.6, advisor Claude Opus 4.6

## Answers

1. **Valid.** Haiku 5.5 serves high-volume, latency-sensitive tasks such as classification, extraction and routing. It can be advised by `claude-haiku-5-5`, Sonnet 5.6, 5.5 and 5, Opus 5.6, 5.5, 5, 4.8 and 4.7, and Mythos or Fable 5.2, 5.1 and 5.
2. **Rejected.** Sonnet 5 has the same list as Haiku 5.5, which omits both Sonnet 4.6 and Opus 4.6.
3. **Rejected.** Sonnet 5.6 takes `claude-sonnet-5-6`, Opus 5.6, 5.5 and 5, and Mythos or Fable 5.2, 5.1 and 5. Opus 4.8, Opus 4.7 and Sonnet 5.5 cannot advise it.
4. **Rejected.** Mythos 5.2 and Fable 5.2, the models for demanding reasoning and long-horizon agentic work, have exactly two options: `claude-mythos-5-2` and `claude-fable-5-2`.
5. **Valid.** Sonnet 4.6 accepts 17 advisors. Six are Mythos and Fable models (5.2, 5.1, 5), six are Opus models (5.6, 5.5, 5, 4.8, 4.7, 4.6), four are Sonnet models (5.6, 5.5, 5 and `claude-sonnet-4-6`), and one is Haiku 5.5.